# A Pairing Session on Getting Claude Calls into a Service's Trace

Two developers sat down with a Python service that already emitted OpenTelemetry traces and had recently started calling the Claude API.

**Ines:** I want our trace to show the Claude work underneath the step that asked for it. Do I have to pass an ID around?

**Tom:** Not where we use the Anthropic Python SDK. You open one of our spans and make the SDK call while it is current. Here it is with a beta session call, assuming `client` and `session` already exist.

```python
from opentelemetry import trace

tracer = trace.get_tracer("my-service")

with tracer.start_as_current_span("summarize_issues"):
    client.beta.sessions.events.send(
        session.id,
        events=[{"type": "user.message", "content": [{"type": "text", "text": "Summarize the open issues"}]}],
    )
```

**Ines:** What shape does that give us?

**Tom:** Three levels. `summarize_issues` is on the outside. It contains the SDK's span, and the SDK's span contains the Claude API span.

**Ines:** One module builds its own HTTP requests and never imports `anthropic`. What about that one?

**Tom:** That is the second way of connecting. With raw HTTP, or any client other than the SDK, we put the trace context in the request headers ourselves. The header that does the linking is `traceparent`, and the propagator writes it into our dict from whichever span is active.

```python
from opentelemetry.trace.propagation.tracecontext import TraceContextTextMapPropagator

TraceContextTextMapPropagator().inject(headers)
```

**Ines:** So the question for each call site is whether the SDK sends the request.

**Tom:** Yes. If it does, wrap the call in our span. If it doesn't, inject into `headers` before sending.